**Q: I use Claude Code logged in with my Pro account. Since it's a developer tool, I assume the API training rules apply to me?**

No, the consumer policy applies to you. Anthropic's consumer policy on using data for model training covers Claude Free, Pro and Max, and it also covers Claude Code when accounts on those plans use it. What matters here is that your account is on the Pro plan, so your coding sessions are handled under the same terms as your chats. Commercial products, such as Claude for Work and the Anthropic API, are covered separately in their own Anthropic Privacy Center article, so look there only if you use one of those products.